A colleague in another office offers to help interpret replay results for a drone flight-planning assistant on Claude Haiku 5.5, and the developer needs something to send that holds no pilot's chat text.

The `--json` output of `drop_block_probe.py` fits. That probe replays captured requests to measure preserved thinking, the Claude API check that drops or rejects `thinking` blocks once earlier history has been edited. Its JSON report holds request ids, statuses, entries, headers, digests, token counts and file names. It contains no message content.

One step comes before sending: search the file for part of the API key or token used for the run. Once that search comes back clean, the report is safe to share. The captures themselves stay put, and so does `prefix_diff.py` output, whose attribution lines quote changed conversation content.